`tool_use_id` links the two results of one background call in an async tool loop on the Claude Messages API. The running result, sent when the work starts, and the final result, sent later, both carry the same value. Anthropic's Python example uses that ID as the key of two dicts: `running` holds each call's future, and `packages` holds the name of the package under test.

```python
running: dict[str, futures.Future[str]] = {}
packages: dict[str, str] = {}

packages[tool_use_id] = package
running[tool_use_id] = executor.submit(run_tests, package)
```